# Patched code, unpatched history

Deploying a bug fix does nothing to transcripts already in your database. If your old code changed content ahead of a Claude thinking block, the stored conversation still carries that change when it's loaded again. The Claude API also forgets how you asked it to treat invalid thinking once a request ends. For such conversations, persist the choice alongside the messages, and on every later call send the beta header `thinking-binding-controls-2026-08-01` with `thinking.block_binding.prefix_mismatch_behavior` set to `"drop_block"`, the value that drops the invalid blocks.